**`claude mcp add-json <name> -` in Claude Code**

`claude mcp add-json <name> -` is a form of the Claude Code command for adding an MCP server from a JSON definition. Claude Code 2.1.327, released November 17, 2026, added it. The trailing `-` tells the command to read the server's JSON from standard input (stdin), so any tokens inside that JSON can stay off the command line. This form is not available inside a Claude Code session.

```bash
claude mcp add-json <name> - < server.json
```